Every PC at a regional bus operator runs Windows, including the one where an analyst is building an autonomous timetable checker. The install instructions for Anthropic's `ant` CLI look written for Unix shells, and he normally launches his Python scripts from the Windows side.

For Claude Managed Agents (beta), he can install the CLI inside Windows Subsystem for Linux (WSL) with the curl command:

```bash
curl -fsSL https://platform.claude.com/install/ant.sh | sh
```

Then he signs in from the same WSL shell:

```bash
ant auth login
```

One condition changes his habit. If he signs in with the CLI inside WSL, he must also run his code inside WSL so that it finds the sign-in. The timetable script therefore moves to the WSL shell. There the Claude SDK picks up the credentials automatically, unless `ANTHROPIC_API_KEY` is set.